Can a Java agent keep a tool from executing without putting a check in the tool itself? On the beta tool runner in Anthropic's Java SDK, it can. Each iteration hands you Claude's assistant message ahead of tool execution, so you can examine the requested call and decide to refuse it. You then provide the assistant message plus one `tool_result` per call, and the function never runs. The call that performs this take-over is `runner.setNextParams(...)`. For human-in-the-loop approval in general, the manual agentic loop remains the recommended choice on the Claude API.